# Code review: a shell script that creates an agent with the `ant` CLI

The script under review creates an agent, a beta Claude API resource, with the `ant` command-line tool. `./make-body.sh` is the team's own script, which prints a JSON request body.

```bash
AGENT_ID=$(./make-body.sh | ant beta:agents create --transform id --format raw)
```

**Comment 1: replace the pipe.** A generated body should be saved to a file and then redirected. With a pipe, a document that arrives too late can be missed: `ant` can send the request without it and print no warning.

**Comment 2: this is the wrong "raw".** The goal is an ID with no quotes around it, which is the job of `--raw-output`. That flag strips JSON quotes from string results, as `jq -r` does. `--format raw` is a different option. It prints the raw JSON bytes of the response body and doesn't auto-paginate. On list endpoints it also runs `--transform` against the pagination envelope instead of each item.

**Comment 3: check where the body comes from.** `ant` expands file references such as `@./notes.txt` in a stdin document. It reads each named file and puts the contents in the request. A document can name any file that you can read, so accept one only from a source that you trust as much as your own command line. Confirm what `make-body.sh` copies into its output.

Suggested revision:

```bash
./make-body.sh > body.json
AGENT_ID=$(ant beta:agents create --transform id --raw-output < body.json)
```

Pairing `--transform id` with `--raw-output` yields the single field unquoted, ready for the shell variable.